**Q: Pressing `d` in Claude Code's `/artifacts` list just detaches the thing from my session, right?**

No, `d` deletes. Outside a cloud session, pressing `d` on a selected artifact that you own permanently deletes it after you confirm. An artifact is the live page that Claude Code published to claude.ai, so deleting it affects more than your terminal: the link stops working for everyone, and that includes you as the owner.

Two conditions are worth remembering. The deletion applies to artifacts you own, although the list also shows ones shared with you, and it applies outside a cloud session. If teammates still use the link, decline at the confirmation step.